A user who has a protein sequence and wants to know its family, which Pfam domains it carries, what genes and DNA lie near it, and which samples it came from can get those answers through Claude. The first step is either a lookup by sequence or a match against close known relatives. The Claude marketplace plugin that provides this workflow is mgdb, the metagenomic database.